**I assumed the Java and PHP SDKs spell every EFS workspace field identically, since both use camelCase. True?**

That holds for two of the three fields. When you create an Enterprise Frontier Safeguards (EFS) workspace with the Claude Platform Admin API, Java and PHP agree on the storage names but differ on the key field's last letter: Java writes `externalKeyId`, and PHP writes `externalKeyID`.

| Field | Java | PHP | C# and Go |
| --- | --- | --- | --- |
| `safeguards_storage` | `safeguardsStorage` | `safeguardsStorage` | `SafeguardsStorage` |
| `transcripts_storage` | `transcriptsStorage` | `transcriptsStorage` | `TranscriptsStorage` |
| `external_key_id` | `externalKeyId` | `externalKeyID` | `ExternalKeyID` |

Whichever language you use, point both storage fields at the same bucket, and set the key field only if you use a customer-managed key.